Omar is building a lightweight Model Context Protocol (MCP) client for a terminal tool. His checklist includes receiving diagnostic messages from servers, sorting them by severity and letting users change the verbosity, and it feels like a lot of code for a small payoff.

Those items belong to MCP Logging, which lets servers send structured log messages to clients through the protocol. SEP-2577, a Final MCP proposal created on 2026-04-14, reached a similar judgment and deprecated it. Having log message types, severity levels and the `logging/setLevel` request in the core specification increases the implementation surface for all clients and servers, and the value is low relative to that complexity.

Logging remains fully functional during the deprecation period, so servers may still send `notifications/message`. Omar should avoid designing new features around it and plan for its eventual removal.